**Do I need to check `stop_reason` on each message from the Claude tool runner to spot the final answer?**

Not for that purpose. The SDK tool runner (beta) ends iteration when Claude stops calling tools, so the last message it yields is the final response. Keep a reference to each message as you iterate, and use the one left when the loop exits.

If you don't need the intermediate turns, most SDKs have a one-shot call that runs the loop to the end: `runner.until_done()`, `runner.runUntilDone()` or `RunToCompletion()`, depending on the language.

One version caveat applies with server-side tools. Releases before `anthropic` 1.1.0 (Python) and `@anthropic-ai/sdk` 0.121.0 (TypeScript) end the runner on a `pause_turn` and return that paused turn as the final message, with no error.